**Q: My vendor list has two names that look like the same guy. Will the tax-season-organizer skill combine them for my 1099s?**

It is written not to. The skill, from Anthropic's small-business plugin, tells Claude not to auto-merge payees just because their names sound similar. Its example pair is "Bob Smith" and "Robert Smith Design LLC", who could be different people, or could be one person's sole proprietorship versus their LLC.

Claude is instead told to flag likely duplicates for human review, showing each amount and the combined total. The sample wording is: "These look like they may be the same person — confirm before filing: Bob Smith (USD 1,200) | Robert Smith Design (USD 800) — combined would be USD 2,000".